**Q: A user swears they switched the reply mode in a Slack channel shared between two of our Grid workspaces, but Claude Tag's `updated_at` still shows last week. Are they mistaken?**

They may well be right. In the Claude Tag API (beta, Claude Enterprise organizations only), `updated_at` might not move when a person changes the reply mode of a channel shared across workspaces of an Enterprise Grid. An old timestamp doesn't disprove their account.

A second kind of change can also leave the field alone: attaching or detaching a Claude Tag Bundle doesn't move `updated_at` by itself. To track attachments, check where the Bundle is attached instead of watching the channel's timestamp.